lpm-skills, hosted at github.com/legalopsconsulting/lpm-skills, is the registry that the legal-builder-hub plugin watches by default. The plugin is published in Anthropic's anthropics/claude-for-legal repository and uses registries as sources of community legal skills. lpm-skills covers legal project management and is practice-area agnostic. Users can add other registries with `/legal-builder-hub:registry-browser`.